"It does NOT create or modify users, only searches existing ones." That sentence marks the limits of a user-search tool, and it closes the summary that begins a longer piece of tool documentation. After the summary come blocks labeled Args, Returns, Examples and Error Handling. The whole is the sample docstring for `search_users` in the Python MCP server guide of the mcp-builder skill in anthropics/skills. The guide requires each tool on an MCP server to carry such a comprehensive docstring, with types stated explicitly.